The same transcript search product runs for a dozen customers on Claude Enterprise, and its vendor gets two odd reports. One customer sees nothing older than a month from staff machines. Another finds that certain sessions never show up at all.

Data-handling settings explain both, because they narrow what the Compliance API session endpoints return. An organization with HIPAA readiness enabled gets local session data, meaning sessions on users' machines, for Cowork and Claude Code only, and that data is stored for 30 days. Sessions for which zero data retention is in effect are excluded.

The vendor's onboarding form should ask about both settings. For a customer with HIPAA readiness enabled, the import must run well inside the 30-day window and should expect no local sessions from other Claude products.